**Questions about plugins that connect mid-conversation**

*My agent on Claude Fable 5.1 loses its earlier reasoning when a plugin connects. Why?*

Claude Fable 5.1 has preserved thinking. The `signature` of each `thinking` block records the set of `tools`, the top-level `system` prompt and every earlier message. A tool list that grows between requests no longer matches that record, so the reasoning is dropped (`drop_block`) or the request fails (`error`).

*What does the Claude API offer for changes partway through a conversation?*

Mid-conversation system messages and tool changes cover this. The pieces are messages with `role: "system"`, `clear_at`, and the pair `tool_addition` / `tool_removal`.

*The connector re-lists its tools, or a tool's definition changes under the same name. Is that covered?*

Defining a tool inside a message is a beta feature, `inline-tools-2026-09-15`. Without that beta, these two shapes have no natural append-only form, that is, no natural way to express them without changing something already sent. A rename-and-withdraw form exists but is rarely worth it.

*Can I assume the preserved-thinking opt-in controls work wherever I deploy?*

No. Their availability is per platform. Check it for the platform that your integration runs on before you plan around them.

*I also want to fix a re-rendered system prompt. Can both fixes ship as one patch?*

Keep them apart. A preserved-thinking migration delivers one diff for each cause, numbered by the order in which they are applied. Every diff carries the break share (the share of conversations with a break) before and after, and one of three tags: *applied and measured*, *proposed*, or *needs an eval*.